**A cooking chat fails when it shifts down a gear**

A recipe assistant opens each conversation at `high` effort to build a weekly meal plan, then switches to `low` for small follow-up questions. Thinking is turned off throughout. The Claude API accepts the first turns, then returns a 400 error once the effort level (`output_config.effort`) changes:

```text
messages.N: output_config.effort 'low' differs from the 'high' in effect before it; effort cannot change when thinking is disabled on this model. Use effort 'high', or enable thinking.
```

Some Claude models limit effort when thinking is off through `"disabled"` or `"between_tools"`. On those models, effort also can't change mid-conversation, even to a lower level. The `messages.N` prefix gives the position of the message that set the new level, which shows the developer where to look.

She can keep one level, `high` or below, for the whole conversation. Changing levels between turns requires omitting `thinking` or sending `thinking: {"type": "adaptive"}`.